**List Sessions (Managed Agents on Amazon Bedrock, beta)**

List Sessions is the beta Claude API endpoint at `GET /anthropic/v1/sessions` that returns Managed Agents sessions on Amazon Bedrock. Two headers are optional: `anthropic-version`, a string, and `anthropic-beta`, an array of beta names. The response holds a `data` array with one list item per session, together with the pagination cursors `next_page` and `prev_page`.

```bash
curl https://bedrock.$AWS_REGION.amazonaws.com/anthropic/v1/sessions \
    -H 'anthropic-version: 2026-10-21' \
    -H 'anthropic-beta: managed-agents-2026-04-01' \
    --aws-sigv4 "aws:amz:$AWS_REGION:bedrock" \
    --user "$AWS_ACCESS_KEY_ID:$AWS_SECRET_ACCESS_KEY" \
    -H "x-amz-security-token: $AWS_SESSION_TOKEN"
```